**My laptop isn't managed by IT. Do I need an admin to push managed settings before `/login` will open our Claude apps gateway?**

Not since Claude Code 2.1.295 (October 8, 2026). That release added support for two keys in your own user settings: `forceLoginMethod: "gateway"` and `forceLoginGatewayUrl`. Put both there, with the URL key pointing at your Claude apps gateway, and `/login` opens on that gateway.

```json
{
  "forceLoginMethod": "gateway",
  "forceLoginGatewayUrl": "<your gateway URL>"
}
```

The condition to note is that this support applies to machines with no managed settings, which is the case you describe.